The Anthropic PHP SDK, Anthropic's official library for calling Claude from PHP, includes two helpers beyond plain requests. One is a tool runner, in beta, called as `$client->beta->messages->toolRunner()`. The other is structured output support through `StructuredOutputModel` classes. The Agent SDK is not part of what PHP gets. Through at least version 1.22.0, neither helper works with `MantleClient` (Amazon Bedrock) or `Foundry\Client` (Microsoft Foundry), where the manual tool loop and a raw schema take their place.